**Planning to script one Claude Platform workspace per internal project, possibly over a thousand. Any ceiling to design around?**

Yes. By default, a Claude Platform organization can have at most 1,000 workspaces. Two kinds are left out of that count: archived workspaces and the organization's default workspace. A workspace for a finished project stops counting once it has been archived.

Your script should handle the failure case. An attempt to create a workspace while the organization is at the limit returns a `400` error with this message:

```
Workspace limit reached
```

The figure of 1,000 is a default, so if your projects need more than that, contact your account team.